Filling in a federation rule for Claude Workload Identity Federation (WIF) means placing three IDs in three fields, and the first characters of each ID tell them apart. The rule names the issuer of the tokens in `issuer_id`, the service account they map to in `target.service_account_id`, and the workspace in `workspace_id`.

```json
"target": { "type": "service_account", "service_account_id": "svac_..." }
```

As the snippet shows, a service account ID starts with `svac_`. The issuer's ID starts with `fdis_`, and the workspace's with `wrkspc_`.